# Questions about the 1099 package from tax-season-organizer

*These answers describe the year-end 1099 mode of `tax-season-organizer`, a US federal tax skill in Anthropic's small-business plugin for Claude.*

**Does the skill file my 1099s?**
No. Its instructions say not to file anything. The package is prep material, and its header opens with "Prepared for review by your accountant — not tax advice."

**What do the W-9 marks beside each payee mean?**
Every payee flagged for a 1099 carries one of three statuses:

- ✅ W-9 on file: the ledger's vendor or contact record contains an EIN or SSN.
- ⚠️ Missing: no W-9 is on file, and one must be collected before filing.
- ❓ Unknown: the available data does not show either way.

**Which parts of the package matter most?**
The skill singles out two. The missing-W-9 action list comes with a deadline, since absent W-9s block filing and filing is due January 31. The payment processor note covers contractors paid only through PayPal or Stripe, who may already be getting a 1099-K; whether a 1099-NEC is also needed is the accountant's decision.

**If a contractor's SSN is in my ledger, will it appear in the package?**
The skill forbids it. Claude is told never to reproduce a contractor's SSN, or a full bank or card number, in the packet, in chat or on a rendered page. The status mark records that a W-9 is on file.

**Is any identifying number allowed?**
A business EIN on a 1099 is permitted, and the skill describes it as the single designed exception.